Porting end-customer attribution for the Claude API from one Anthropic SDK language to another means renaming one option, while the result stays the same `anthropic-user-profile-id` header carrying a `uprof_` user profile ID. Go and C# code sets `UserProfileID`, PHP code sets `userProfileID`, Java code calls `.userProfileId()`, and Python code passes `user_profile_id`. From the `ant` CLI, the equivalent is `--user-profile-id`.